**Troubleshooting: Claude Fable 5.2 requests in Java that stop, fail or will not compile**

*Symptom: a `claude-fable-5-2` request ends with `stopReason()` equal to `Optional.of(StopReason.REFUSAL)` and nothing further happens.* Refusal fallbacks on the Claude API must be requested, and a refused request sent without them just stops. New Claude Fable 5.2 code should send the server-side `fallbacks` parameter as a matter of default, on the beta messages call with the header `server-side-fallback-2026-07-01`. Build the request with the `MessageCreateParams` from `com.anthropic.models.beta.messages` and send it through `client.beta().messages()`:

```java
MessageCreateParams params = MessageCreateParams.builder()
    .model("claude-fable-5-2")
    .maxTokens(16000L)
    .fallbacksDefault()
    .addBeta(AnthropicBeta.SERVER_SIDE_FALLBACK_2026_07_01)
    .addUserMessage("Hello")
    .build();
```

To pick the models yourself, use `.fallbacksOfFallbackParams(List.of(BetaFallbackParam.builder().model(Model.CLAUDE_OPUS_4_8).build()))`.

*Symptom: after moving to the beta builder, `addUserMessageOfBetaContentBlockParams` is rejected by the compiler.* The correct call on that builder is `.addUserMessageOfContentBlockParams(...)`. Fill it with `BetaContentBlockParam` items, such as `BetaContentBlockParam.ofImage(BetaImageBlockParam.builder()...build())`.

*Symptom: the call throws instead of returning a response.* Catch `AnthropicServiceException` from `com.anthropic.errors` and read `.errorType()`. The result is an `Optional<ErrorType>`, and values like `RATE_LIMIT_ERROR` and `OVERLOADED_ERROR` let the program tell one failure from another:

```java
try {
    client.messages().create(params);
} catch (AnthropicServiceException e) {
    e.errorType().ifPresent(type -> System.out.println("Error type: " + type));
}
```

That snippet shows the non-beta `client.messages()` path, whose `params` come from `com.anthropic.models.messages`.